# Code Review: Shutdown and Structure in a Rust MCP Client's `main`

This review compares a draft entry point with the Rust version of the Model Context Protocol (MCP) tutorial "Build an MCP client". The draft, with argument handling left out:

```rust
dotenvy::dotenv()?;
let mut client = MCPClient::new()?;
client.connect_to_server(&server_args).await?;
client.chat_loop().await?;
client.cleanup().await?;
```

**`.env` should not be mandatory.** The tutorial's `#[tokio::main]` function writes `let _ = dotenvy::dotenv();` and ignores failure, since the API key may already be in the environment.

**An early `?` skips cleanup.** If connecting or chatting fails, the draft returns before `cleanup` runs. The tutorial captures the outcome first, cleans up, and propagates errors last (its missing-key check, which sits between the two calls, is left out here):

```rust
let result = async {
    client.connect_to_server(&server_args).await?;
    client.chat_loop().await
}
.await;

let cleanup_result = client.cleanup().await;

result?;
cleanup_result?;
```

**What would be lost.** The `cleanup` method stops the MCP session and the server's child process:

```rust
async fn cleanup(&mut self) -> Result<()> {
    if let Some(session) = self.session.take() {
        let _ = session.cancel().await;
    }
    Ok(())
}
```

**Check the braces.** `cleanup` is the last method before the closing brace of `impl MCPClient`, the block that also holds `request_model` and `chat_loop`. Both `main` and `convert_tools(tools: &[McpTool]) -> Vec<ToolDefinition>` are free functions and belong outside that block.